**How a PDF passage is located in a Claude API citation**

The format of a Claude API citation depends on the kind of document being cited. Plain text documents produce a char location format and custom content documents a content block location format, while PDFs are located by page. Code that parses a PDF citation can read the passage from `cited_text`, the document's name from `document_title`, and the pages from `start_page_number` and `end_page_number`; those are the fields printed in the Claude Cookbook's raw response from `claude-sonnet-5-5`. The marker that identifies this format is the citation's type field:

```json
"type": "page_location"
```